`.strict()` is a method chained onto the end of a Zod `z.object()` schema, and it forbids extra fields in the input. Zod is the runtime validation library used in the mcp-builder skill's Node/TypeScript guide to building MCP servers, part of Anthropic's anthropics/skills repository. That guide is written for v1 of `@modelcontextprotocol/sdk` and is intended only for projects already using v1. Its user-creation schema ends with the call:

```typescript
const CreateUserSchema = z.object({
  name: z.string()
    .min(1, "Name is required")
    .max(100, "Name must not exceed 100 characters"),
  email: z.string()
    .email("Invalid email format"),
  age: z.number()
    .int("Age must be a whole number")
    .min(0, "Age cannot be negative")
    .max(150, "Age cannot be greater than 150")
}).strict();  // Use .strict() to forbid extra fields
```